**Q: I'm about to move my app from Claude Sonnet 5.5 to Claude Sonnet 5.6. Can I still turn thinking off on the new model?**

No. Thinking, the reasoning Claude does before it answers, is always on in Claude Sonnet 5.6 (API model ID `claude-sonnet-5-6`), and it can't be turned off. Anthropic announced this in its changelog on December 21, 2026, and called it a breaking change from Claude Sonnet 5.5. Any requests in your app that skip up-front thinking need updating before you switch. In practice, look for calls that set `thinking.type` to `between_tools`, because Sonnet 5.6 rejects those with a 400 error. Anthropic's advice is to change that value to `adaptive` first.